A practice profile that marks trademark as out of scope yet still has a trademark watch service configured is in conflict with itself. So is one that sets an aggressive enforcement posture alongside the rule "all C&Ds go to outside counsel" (C&Ds being cease-and-desist letters). If an edit would produce a mismatch like these, Claude is instructed to point out the tension to the user. The instruction is one of the guardrails in `/ip-legal:customize`, the profile-editing skill of the ip-legal plugin in Anthropic's claude-for-legal GitHub repository.